Malik Castro has been given one week to find out whether his team's billing service can move to a new message queue. At the end he owes two write-ups in Confluence: a short account for the product director, and a detailed one for the engineers who would do the migration. He also wants each recommendation tied to what he actually found.

The Engineering Spikes plugin in the Claude marketplace is described as covering this kind of work. An engineering spike is a short investigation, and a timeboxed one has a fixed limit like Malik's week. According to its listing, the plugin is for planning timeboxed engineering spikes, tracing evidence to decisions, and delivering separate stakeholder and technical documents for Confluence. Those three stated purposes line up with Malik's plan, his evidence trail and his two audiences. The plugin is made by Lex from SigmaStudioz.